Copying answers out of a chat window and pasting them into files is a step that Anthropic removes with one of its products. In that product, a person supplies a goal and picks the folders and tools Claude may use. Claude then runs the task in those places and hands back polished work for review, and the person can steer the task from any location. The product is called Claude Cowork.